**My interrupted session is sitting idle after I resumed the agent. Is it dead?**

*Context: self-hosted Claude Managed Agents. The session was mid-task when we paused the agent over a risk detection finding.*

No, that is expected. A session that an agent pause stopped continues at its next message once the agent has been resumed, so it picks up again when it receives one.

Don't count on it having its old sandbox, however. Pausing an agent ends the sandboxes of all its sessions, and resuming doesn't bring them back. The session can carry on, but the sandbox that the pause ended is not restored.